Getting from an app description to a deployment in the Falcon console takes five steps when Claude does the work: splitting the request into capabilities, scaffolding every capability with the Foundry CLI, handing implementation to the appropriate skill, validating the manifest, and deploying. This is how a request is processed by the CrowdStrike Falcon Foundry plugin for Claude.